**Fine-grained token for a mounted GitHub repository**

A fine-grained token with the minimum permissions is the recommended GitHub token for a repository mounted in a Claude Managed Agents (beta) session. Sandbox code can fetch from and push to the mounted repository with the token for the whole session, so grant write access only if the agent must push. The same reasoning covers any key in a vault: the agent can do anything the key allows, so the service that issues it should grant only the permissions the agent needs.